**Do I need two requests, one for a Slack channel's Claude Tag values and another for where they were set?**

One request covers both. In the Claude Tag API (beta, Claude Enterprise organizations only), read the channel with `include_inherited` set to `true`. The response carries two objects keyed by setting name. `settings` gives the value in force in that channel, and `sources` says where each value originated: the channel itself, its workspace, your Slack defaults (organization-wide values set in claude.ai), or the built-in value. An excerpt:

```json
"settings": { "reply_mode": null },
"sources": { "reply_mode": { "type": "default" } }
```

Here `reply_mode` has source type `default`, so no level sets it and the built-in value applies.